Nomvula, a procurement analyst at a publisher, groups Claude spend by cost code and finds two rows that match no code. A project she knows exists is also missing.

She's reading the Spend by project report under Organization settings > Usage, grouped by a project tag, a beta feature on Claude Enterprise plans that labels projects with an organization's codes. The two rows mean different things:

- "Not in a project" is spend outside any project, including Claude Code sessions with no project set.
- "No tag value" is spend in a project that has no value for the selected tag.

The missing project may simply have been idle. Projects with no usage don't appear, and a project shows up once it's been used in the chosen dates. Reporting also starts when project tags became available to the organization, so earlier dates shouldn't be treated as the full history.